**Billing for Claude Approvals**

Claude Approvals, the GitHub pull request check in public beta for Claude organizations on Team and Enterprise plans, bills the organization's usage credits. The charge is measured in tokens and covers two things that a policy starts: Code Reviews, which come from the Claude Ship review agent, and classifier runs, in which a model judges a question such as how risky a change is. These charges also apply while the policy is in observe mode and isn't yet enforced.